**Vendor's API response arrived late. Forward it as a system message?**

*Experienced with agents, new to this feature. An external service replied while Claude was busy. Since the Messages API lets me append `role: "system"` entries to `messages`, that looks like a convenient delivery channel.*

Don't use it for that. A vendor's response is third-party content, in the same category as tool output and retrieved documents, and all of it belongs in `tool_result` blocks. A mid-conversation system message is treated as coming from you, the application operator, and takes precedence over user turns when the two conflict.

The only relayed input suited to the system role is input from the conversation's own end user. Even that has an exception: on Claude Sonnet 5.5 and Claude Haiku 5.5, the user's words go in a `text` block after the last `tool_result`.